**Q: Just checking before I let this near my files: my original CAD model stays untouched when design-space-explore runs, correct?**

Correct, that is what the skill requires. In Anthropic's Claude for Manufacturing plugin, design-space-explore makes every variant a new document or a clearly named configuration, never an in-place edit to the base model. It also has Claude state what was created, with its document reference, as each variant completes and not only at the end of the batch. The rule exists because the base model is what you will keep working from after the run. An accidental edit to it could not be fixed by re-running the skill, since the input that the next run needs would already be gone.